**Can I derive the dark Claude button by just flipping the light one's text and background?**

That gets the background right and the text wrong. The dark button's background is `#141413`, which is the light button's text color, but its text is `#FAF9F5`, not the light button's `#FFFFFF` background. The border is `#73726C`, and the background on hover is `#262624`. The logo is `#D97757`, the same as on the light button.

```css
.claude-button-dark {
  --claude-button-fill: #141413;
  --claude-button-fill-hover: #262624;
  --claude-button-text: #FAF9F5;
  --claude-button-border: #73726C;
}
```

These values cover both the sign-in and Linked billing buttons of Claude Platform OAuth, a Beta Service that can change and might not suit production use.